Priya is the organization Owner for a logistics consultancy on a Claude Team plan. The card on file belongs to a partner at the firm, and she wants the firm's name printed on upcoming invoices. She has opened Organization settings > Billing, started updating the payment method, and checked "Use a different name on invoices". She is unsure whether ticking the box finishes the job.

One more step remains. After checking that box, the Owner enters the company name in the "Bill to" field, which ensures that the name is reflected correctly on the invoice. Priya types the consultancy's name there as it should appear. The new name will apply to future billing cycles only, because previously completed invoices on a Claude Team plan can't be updated retroactively.